**Building a full inventory of a workspace's channels**

For an inventory of every channel in a Slack workspace, go to Slack, which holds the complete list. Claude Tag sees a subset: the channels and workspaces for which it has a settings record, called set up. A report built only from Claude Tag data would leave out each channel that was never set up. That subset is what List Slack Channels and List Slack Workspaces return in the Claude Tag API, a beta that only Claude Enterprise organizations can use.